Amara coordinates volunteers for a food bank and has a developer account for Claude. She knows she wants instructions that turn messy sign-up notes into tidy shift summaries, but she has stared at an empty box for twenty minutes and keeps borrowing wording from forum posts.

The prompt generator is the tool that matches her problem. A prompt is the set of instructions sent to Claude. According to the evaluation set of the Claude Cookbook guide "Retrieval augmented generation" (July 2, 2024), a prompt generator tool was released on May 10, 2024, and was made available through the Developer Console. The same evaluation set names the Developer Console with its prompt generator as one interactive way to learn Claude's capabilities.

The Developer Console is therefore where Amara should look for the tool, keeping in mind that the date and location reflect what was reported in 2024.